Kenji is wiring a library catalogue search into a Claude API chatbot. After he declared the search function in the `tools` array, some replies stopped containing a finished answer. He started scanning the reply text for words like "search" to guess when to run his function.

No guessing is needed. When Claude wants to call a tool, meaning a function the developer has exposed to it, the API response has `stop_reason: "tool_use"`. It also contains a `tool_use` content block that names the tool and gives the input Claude wants to call it with. That stop reason is the signal for his code to run the tool. In the Claude TypeScript SDK, with `response` as the result of `client.messages.create`:

```typescript
if (response.stop_reason === "tool_use") {
  const calls = response.content.filter((block) => block.type === "tool_use");
  for (const block of calls) console.log(block.name, block.input);
}
```

He runs the function named in `block.name` with `block.input` and returns the result to Claude.